**Filter combinations on the Compliance API remote session list**

Remote sessions are the sessions that run in the cloud, and Claude Platform's Compliance API lists them at `GET /v1/compliance/apps/sessions/remote`. The endpoint restricts which query parameters may appear together. A forbidden combination fails with status 400 and type `invalid_request_error`.

*Ordering by activity.* Setting `order_by=updated_at` is how a client polls for sessions with new activity. This order needs a starting point, given as `updated_at.gte` or `updated_at.gt`. Beside that bound, `organization_ids[]` is the single filter that it tolerates. A request that omits the bound, or adds any other filter, receives:

```text
order_by=updated_at requires updated_at.gte or updated_at.gt, and allows no other filter except organization_ids[].
```

The dependency also runs the other way. An `updated_at` filter is valid only when `order_by=updated_at` accompanies it. Both available filters are lower bounds: `updated_at.lt` and `updated_at.lte` are not offered, so the request cannot close the window at its later end.

*How far back the bound reaches.* On the first page, the `updated_at.gte` or `updated_at.gt` value has to fall inside the last 30 days, and an earlier value is rejected with a 400. Older sessions are read by listing in the default order, `order_by=created_at`.

*Filtering by project.* The `project_ids[]` filter has two companion rules. It must be sent with exactly one `organization_ids[]` value, so a request with none or with two fails. It also cannot share a request with `user_ids[]`.

| Request contains | Must also contain | Must not contain |
| --- | --- | --- |
| `order_by=updated_at` | `updated_at.gte` or `updated_at.gt` | Other filters, apart from `organization_ids[]` |
| An `updated_at` filter | `order_by=updated_at` | `updated_at.lt`, `updated_at.lte` |
| `project_ids[]` | One `organization_ids[]` value | `user_ids[]` |